**What the CDS MCP plugin searches**

The CDS MCP plugin, found in the Claude marketplace, is used to search two kinds of material. One is CDS models, and the other is CAP documentation, where CAP is the SAP Cloud Application Programming Model. Its listing states the function as "Search CDS models and CAP documentation." The plugin is a Model Context Protocol (MCP) server meant for AI-assisted development of CAP projects.